# Design note: tool calling through Microsoft.Extensions.AI in the C# MCP client

**Context.** The C# quickstart client for the Model Context Protocol (MCP) is a chatbot that lets Claude use tools offered by an MCP server. The project is created with `dotnet new console -n QuickstartClient`, and inside that folder `dotnet add package` installs four dependencies: `ModelContextProtocol`, `Anthropic`, `Microsoft.Extensions.Hosting` and `Microsoft.Extensions.AI`.

**Design.** The chat side relies on Microsoft.Extensions.AI and its `IChatClient` interface. An `AnthropicClient` receives the API key from configuration, is exposed as a chat client for the model `claude-haiku-5-5`, and is passed through a builder:

```csharp
using var anthropicClient = new AnthropicClient(new() { ApiKey = builder.Configuration["ANTHROPIC_API_KEY"] })
    .AsIChatClient("claude-haiku-5-5")
    .AsBuilder()
    .UseFunctionInvocation()
    .Build();

var options = new ChatOptions
{
    MaxOutputTokens = 10000,
    Tools = [.. tools]
};
```

Here `builder` is the application builder that holds the configuration, and `tools` is the list that `mcpClient.ListToolsAsync()` returned from the connected MCP server.

**How the pieces divide the work.** Two settings cooperate to make tools usable:

* `Tools = [.. tools]` in `ChatOptions` hands the server's tools to Claude. The same object sets `MaxOutputTokens` to 10000.
* `.UseFunctionInvocation()` turns on automatic tool invocation, also called function invocation. When Claude requests a tool, the client runs it on the MCP server and returns the result to Claude.

**Consequence.** Because the `IChatClient` handles invocation automatically, `Program.cs` contains no hand-written code that inspects tool requests and dispatches them. The application reads input, sends it to Claude with these options, and displays the response.